# How to edit a published listing in the Claude connector directory

These steps are for authors whose organization has a remote MCP server published in the Claude connector directory. The dashboard uses the same access as submitting a connector, and it shows only your own organization's submissions.

1. **Open the submission.** Go to claude.ai/directory/manage and select the connector. Its submission detail page is where listing edits are made.

2. **Change the fields you need.** Three groups can be edited directly:
   - *Listing metadata:* the tagline, description, categories, tool and prompt names, links to your documentation and privacy policy, support contact, and icon.
   - *Company details:* the company name and the website.
   - *Display name:* the connector's name, covered by the warning below.

3. **Save as you work.** Saving and submitting are separate actions, so you can save several edits before asking for approval.

4. **Submit for review.** After you submit, the changes are shown as pending. They remain in that state until a reviewer approves them.

5. **Discard if you change your mind.** Pending changes can be thrown away at any point before approval.

**Warning about renaming.** The display name field accepts edits, but a new name on a published server affects the people who already use it, and the change requires re-review.

As an example, a team that has moved its help desk and redrawn its logo can update the support contact, replace the icon, and correct the documentation link on the same page, saving after each edit. The team then submits the changes. If someone notices the wrong icon file while the changes are still pending, the team can discard them, make the edits again with the right file, and submit once more.